**I've written two functions with `@tool` in Python, and I can't work out how my Claude Agent SDK agent gets hold of them. What's the missing step?**

Bundle them into an MCP server, then hand that server to the agent. In the Claude Agent SDK for Python, `create_sdk_mcp_server` groups custom tools under a server name and version, and the `mcp_servers` field of `ClaudeAgentOptions`, the agent's configuration object, attaches the result.

```python
from claude_agent_sdk import create_sdk_mcp_server, ClaudeAgentOptions

my_server = create_sdk_mcp_server(
    name="myserver",
    version="1.0.0",
    tools=[my_tool, another_tool],
)

options = ClaudeAgentOptions(
    mcp_servers={"myserver": my_server},
)
```

Here `my_tool` and `another_tool` are your two decorated async functions. One server holds both of them through the `tools` list, and `mcp_servers` is a dict that pairs a key with the server object.